**Named stop reasons in an MCP sampling result**

`"endTurn"`, `"stopSequence"`, `"toolUse"` and `"maxToken"` are the four explicit stop values that SEP-1577, a Model Context Protocol (MCP) proposal created on 2025-09-30, listed for sampling results. Any other string stays valid too, for compatibility. The same finalized proposal, which doesn't reflect later protocol changes, fixed the result's role to `"assistant"`. Both fixes addressed underspecified strings, in the `stopReason` and `role` fields of `CreateMessageResult`, the type returned by `sampling/createMessage`.